**cosign error `no signatures found` for an MCP tunnel release**

`no signatures found` can appear when cosign verifies a Claude Enterprise MCP tunnel chart or image. Check three things:

- cosign is version 3 or later.
- The address is the public one on `us-docker.pkg.dev`.
- The digest matches the MCP tunnel releases list.

After those checks, verify again. If the same message returns, contact your Anthropic account team. The account team is also the next step for any cosign error other than this one and `tuf refresh failed`.